"How many photos does this product grid really need?" asks the owner of a hardware store who is planning a spring tool promotion.

Under the canva-creator skill in Anthropic's small-business plugin, Claude answers by listing each image slot of the Canva template under its own name, such as `Header_Image`, `Product1_Image` and `Product2_Image`. It is told never to roll them up as "product images." The count varies by layout: square Instagram posts usually have 1-2 image slots, while carousels and product grids can have 5+.

How Claude finds the slots depends on the store's Canva plan. On Enterprise, it reads the field names from `dataset[].label` on the brand template:

```
GET /v1/brand-templates/{id}
```

On Pro or Teams, it counts every distinct image rectangle in the template instead.